**Environment-aware commands (Claude Code plugins)**

An environment-aware command is a Claude Code plugin command that uses its argument to choose a configuration file. The first argument, `$1`, becomes part of a path under `${CLAUDE_PLUGIN_ROOT}`, the variable that resolves to the plugin directory. Anthropic's plugin-dev command-development reference recommends the pattern for commands that behave differently per environment, and shows this deployment command:

```markdown
---
description: Deploy based on environment
argument-hint: [dev|staging|prod]
---

Environment config: @${CLAUDE_PLUGIN_ROOT}/config/$1.json

Environment check: !`echo "Deploying to: $1"`

Deploy application using $1 environment configuration.
Verify deployment and run smoke tests.
```